Heap memory mode is used for all three kinds of raw data (video, share and audio) when the quick start of the `video-sdk/linux` skill, in the partner-built Zoom plugin for Claude, initializes the Zoom Video SDK:

```cpp
init_params.videoRawDataMemoryMode = ZoomVideoSDKRawDataMemoryModeHeap;
init_params.shareRawDataMemoryMode = ZoomVideoSDKRawDataMemoryModeHeap;
init_params.audioRawDataMemoryMode = ZoomVideoSDKRawDataMemoryModeHeap;
```

The same object receives `domain = "https://zoom.us"`, `enableLog = true` and a `logFilePrefix`, which is `"bot"` in the example. The type of `init_params`, which carries all six fields, is `ZoomVideoSDKInitParams`.